An account lead at a marketing agency, Fernanda sometimes needs one quick update published. Other weeks she has dozens of posts to prepare, spaced out over time, with tidy links and a chance to hold them back before they go live.

The Postiz plugin for Claude Code supports both scales of work. Simple single-post workflows cover the quick update, through a prompt such as "Upload this image and create a post with it on Instagram". For the larger jobs, it offers advanced JSON-based campaigns, meaning campaigns described in the JSON data format. These support custom delays, draft mode, URL shortening, tags and batch operations.

According to its claude.com marketplace listing, this range makes Postiz "well-suited for automated social media management at scale". Fernanda's setup step is setting the `POSTIZ_API_KEY` environment variable. The plugin is made by Nevo David.